**Why older Claude Code dropped Remote Control after one unanswered refresh**

A single login refresh that got no answer, a timed-out request for example, was once enough to end Remote Control in Claude Code, and the message shown was `Claude.ai login expired — run /login to restore Remote Control`. Signing out on the machine used to produce `JWT refresh failed: no OAuth token — run /login`. Both behaviors belong to versions before v2.1.238. Claude Code now retries while the connection's credential is still valid, and it labels the sign-out case `Signed out of Claude`.